A missing token volume does not announce itself until the Anthropic SDK performs a Workload Identity Federation exchange, because the SDK waits until then to open the JWT file. The symptom is a file-not-found error on the first request. Check that the projected-token volume is actually mounted, then check that its path is identical to the value of `ANTHROPIC_IDENTITY_TOKEN_FILE`.